**Q: I like to open the results message with a line such as "Here's what the tools returned". Harmless?**

Move that line or remove it. In the Claude API, the user message that carries tool results must place all of its `tool_result` blocks ahead of any text content. If you want text in that message, it goes after the last result, and an introductory sentence at the top breaks the rule.

Two formatting rules keep parallel tool use, meaning Claude issuing several tool calls in one response, working as the conversation continues:

1. All tool results for a turn go back in a single user message.
2. No text content precedes the `tool_result` blocks in that message.

Check your message-building code against both, since each one matters for continued parallelism.